**Q: Which GraphQL query starts a TRES Finance export? I can't tell which one belongs to which report.**

It depends on the report's `entitiesType`, its category. The `tres-report-create` skill in the TRES Finance plugin for Claude Code gives this mapping:

| entitiesType | Query |
|---|---|
| LEDGER | `transaction` |
| ASSETS, BALANCE, HISTORICAL_BALANCE | `organizationBalance` |
| ACCOUNTS, GENERAL | `internalAccount` |
| STAKING_DATA | `stakingYieldRecord` |
| AUDIT_LOG | `auditLog` |
| LOGIN_HISTORY | `loginHistoryExport` |

The skill runs the query, with the export parameters, through the `execute` tool of the `tres-mcp` MCP server, and validates it first with `validate_query` if unsure. One exception applies: Cost Basis Inventory is a BALANCE report but is triggered through `transaction`.